`bodyless_method_body` is a deny code of `srt-proxy`, the standalone proxy in Anthropic's Sandbox Runtime (srt), returned with status `403`. It applies when the decider, the process that rules on requests, answers `need_body` for a `GET`, `HEAD` or `OPTIONS` request that carries a body, meaning a non-zero `Content-Length` or any chunked content. Nothing is sent upstream. These methods are judged without their body, and the proxy will not show the decider an empty body and then forward the real one.